A QA engineer named Tomás is chasing a checkout page that spins forever, and he wants to see which requests the page sent and what came back. The browser toolset in Anthropic's beta Messages API has a tool for this, `read_network` (`BetaBrowserReadNetworkToolUseBlock`). It returns one line per network request, with the method, URL, status, MIME type and timing. Its one input is an optional `tab_id`.

The time window matters for his diagnosis. The tool reports requests recorded since the driver attached to the tab and since the last read. If the checkout tab was already open before the driver attached, an empty result does not mean the tab had no traffic, so Tomás should not read it as proof that the page sent nothing.